Claude Models on Google Cloud (Anthropic managed) is the Claude API, operated by Anthropic, that a developer reaches through a Google Cloud project. Google supplies three surrounding pieces. Requests authenticate with Google credentials, access is controlled through Google Cloud IAM (Identity and Access Management), and usage is billed through Google Cloud Marketplace. The API itself is run by Anthropic rather than by Google.